**How strict should a no-parameter MCP tool be?**

A Model Context Protocol (MCP) tool that takes no parameters can be strict or loose about its input. To accept nothing but an empty object, it uses `{ "type": "object", "additionalProperties": false }`. To accept any object regardless of properties, it uses `{ "type": "object" }`. To accept any input at all, it uses `true` or the equivalent empty schema `{}`. These are the four `inputSchema` options that SEP-1613, created on 2025-10-06, gives as valid. That proposal is historical, so check the current specification for later changes.